# Where the claim chart sits in patent work

The `/claim-chart` skill belongs to the `litigation-legal` plugin in Anthropic's claude-for-legal repository. In patent mode it builds a claim chart: it breaks the asserted claims into elements and maps each element against a target, such as an accused product or prior art, with a pin cite in every cell.

Two skills from `ip-legal` sit close to it. The first, `ip-legal:infringement-triage` in its patent mode, comes earlier in the sequence. Triage yields a first-pass list of flags, and `/claim-chart` presents itself as the full chart that follows. The second, `ip-legal:fto-triage`, handles FTO (freedom to operate) questions. It runs on the same mechanics but looks at them from the posture of a party that might be accused. When the job is to evaluate one's own product against a patent held by a third party, Claude is instructed to route the work to FTO triage and to use the format of the claim-chart skill.

The skill's instructions set firm limits on what the finished chart means. Claim construction is not decided by the skill. It flags disputed terms and charts the elements under assumptions that it states. The chart also reaches no conclusion: the instructions say "Not infringement, not non-infringement, not liability, not non-liability. Ever."

Invalidity charts carry a further limit. The skill says that its output does not meet the clear-and-convincing burden for invalidity, and that it does not meet the preponderance standard at trial either. What it produces is a prima facie draft, and an attorney reviews it.